**Adding a skill and seeing which skills exist**

To add a new skill through the Claude platform's Skills API, a client sends a **POST** request to `/v1/skills`; that endpoint is named Create Skill. To retrieve a list of skills instead, the client keeps the same path and switches the method to **GET**, which reaches the endpoint named List Skills.

```
POST /v1/skills
GET  /v1/skills
```